Priya runs a small analytics consultancy and wants every agent run to start in a sandbox that already has pandas installed, without describing that setup each time. In Claude Managed Agents, this is the job of an environment, the configuration that sessions (individual runs) point to. An environment is reusable and, unlike an agent, is not versioned, so she creates it once and references it from many sessions. The API reference in Anthropic's launch-your-agent skill creates one with `POST /v1/environments` and this body:

```json
{"name":"<name>-env","config":{"type":"cloud","networking":{"type":"unrestricted"},"packages":{"pip":["pandas"],"npm":[]}}}
```

The `ant` command-line tool offers an equivalent call, shown here without a package list:

```bash
ant beta:environments create --name "<name>-env" --config '{type: cloud, networking: {type: unrestricted}}'
```

Priya saves the returned id and passes it as `environment_id` whenever she creates a session.